Priya ships a language-tutoring app for iPhone and Mac that calls Claude using App Attest. She wants to move the harder grammar explanations to Claude Opus 5.6 and needs to know whether that model is reachable from her setup.

It is. Since January 5, 2027, iOS and macOS apps that use App Attest can call Claude Opus 5.6 (`claude-opus-5-6`) as well as Claude Fable models. One condition comes with them: these models require 30-day data retention. An app that uses Claude Opus 5.6 or a Claude Fable model through App Attest should have its App Store privacy details checked. So Priya's release has two tasks: changing the model that the app calls, and reviewing her App Store privacy details with the 30-day retention requirement in mind.